`https://platform.claude.com/install/ant.sh` hosts the script that installs the Anthropic CLI, `ant`, the command-line client for the Claude API. Piped into `sh`, it sets up the latest release on Linux, WSL or macOS and does not require sudo.

```sh
curl -fsSL https://platform.claude.com/install/ant.sh | sh
```

On macOS there is a second route through Homebrew, which installs the same tool from Anthropic's tap:

```sh
brew install anthropics/tap/ant
```